Being cautious, Dmitri arranged to be asked before anything is pushed from his machine. Now his request to send a change to GitLab produced no push, only an explanation.

On GitLab, Bitbucket, or Azure DevOps, Claude Code's `/ship` command, which opens a merge request or pull request, can print `A permission rule or a hook in this session applies`. The message has two meanings. Either a permission rule asks about a command such as `git push`, or a hook on shell commands comes from a source such as managed settings, an agent, or a skill.

If Claude offers to push after the review, Dmitri accepts, opens the merge request himself, and types `/steward`. That command starts a watch, Claude's ongoing work on an open request. If no offer comes, he pushes the branch himself. Some hooks also block a watch.